**Q: What can the Zoom recording write scopes do, and does the admin one add anything?**

According to the Zoom plugin's `classic-scopes.md` reference (Anthropic's `knowledge-work-plugins` repository), the classic OAuth scope `recording:write` views and manages your recordings. Its APIs delete meeting or webinar recordings, recording files and transcripts. They recover meeting recordings or a single recording, get a meeting transcript, and update meeting recording settings and an archived file's auto-delete status. They also create recording registrants, update a registrant's status and update registration questions. `recording:write:admin` views and manages all user recordings, and it lists every one of those APIs plus one addition, Delete a meeting's archived files.